**Docker Compose sequence for a wrong MCP tunnel domain or ID**

The Docker Compose sequence deploys a corrected domain or ID on a Claude Enterprise MCP tunnel whose server certificate setup issues. Skip it if only an added host is wrong. Otherwise, work from the deployment directory in this order:

1. On the first host, run `sudo rm data/tunnel-domain`.
2. Run setup immediately.
3. Apply the change on the first host.
4. Correct `.env` on each host added from it, storing a connect token for a new ID.
5. Copy the new certificate to those hosts, which applies the change there.